**Idle stops and 10-minute stalls in Code sessions**

A pause of as long as 10 minutes after every reply, occurring with Claude Desktop closed or the computer asleep, was a defect fixed on 2026-09-15 in v2.110.0. That version also ended the practice of stopping sessions that sat idle in the background, letting them continue to run. Both changes applied to two kinds of Code session in the desktop app: those over SSH and those in WSL.